**Q: I noticed job-post-builder prefers "experience with" over "expertise in" for requirements. I assume that's so the wording scares off fewer people?**

That is the stated reason. The Job Post Structure Guide, a reference file in the job-post-builder skill of Anthropic's Small Business plugin, advises writing "experience with" instead of "expertise in" because it is less intimidating and still accurate. The advice appears under the Required list of the What We're Looking For section, where each line serves as a filter on candidates. It comes with the qualifier "where possible," so it is a preference for the wording and not an absolute ban on the other phrase.